**Q: The Claude API federation examples I've seen use SPIRE config, but our SPIFFE issuer is a different product. How much of the setup carries over?**

Everything on the Anthropic side carries over. Two pieces are specific to your product, and you configure them by following its own documentation: the OIDC discovery endpoint, and how workloads retrieve JWT-SVIDs, SPIFFE's signed JWT identity tokens.

Also make sure the issuer populates `iss` and `iat`. Anthropic's Workload Identity Federation (WIF) requires both claims, while the JWT-SVID spec mandates neither. The `sub` and `aud` claims already work the same across implementations. With `iss` and `iat` in place, configuring Anthropic, acquiring and using the token, and scoping the federation rule follow the same steps as for SPIRE.